A podcast network generates show notes by giving every new episode its own helper agent inside one long-running session. Finished helpers just sit there, and the developer, counting 22 of them, wonders how many more episodes will fit.

In a Claude Managed Agents (beta) multiagent session, each agent works in its own session thread, and a session holds at most 25 child threads at a time. Idle threads keep counting until they are archived. Archiving a thread whose work is complete is optional, and doing it gives that place back. With the Python SDK:

```python
archived = client.beta.sessions.threads.archive(thread.id, session_id=session.id)
print(archived.status, archived.archived_at)
```

The returned object carries `status` and `archived_at`. The call works only on an `idle` thread, so the developer runs it once an episode's notes are delivered.